The IT lead at a regional land conservation trust has to get Claude ready for staff. Some colleagues already have accounts, others are asking about features, and he is unsure what to tackle first.

An answer on sequence comes from "Claude IT Setup for Nonprofits," an on-demand webinar from Anthropic. It breaks Claude setup into five phases and presents them in the order they should be run:

1. Identity and sign-in
2. Data settings
3. Features
4. Launch
5. Bringing existing accounts into the organization

Following that order, he starts with how people sign in, then handles data settings before he turns to the features his colleagues want. Launch comes fourth. The accounts that staff already hold are dealt with in the fifth and final phase, when they are brought into the trust's organization.